**Skyline and the trainee-developer approach to Claude Code**

Skyline is open source software for protein analysis. Researchers use it to detect and quantify proteins in things like blood plasma and tissue, work that is vital for biomarker discovery, disease research and drug development. The project has been in active development since 2008, and its principal developer and maintainer is Brendan MacLean of the MacCoss Lab at the University of Washington. MacLean is a Claude Developer Ambassador, and the lab takes part in Anthropic's Claude for Open Source program.

The codebase is large for the group that looks after it. It holds 700,000+ lines of C#, and a small team has maintained it for 17 years while running 200,000+ automated tests every night. Developers joined, contributed and left, and the code absorbed their work. By 2024 it carried the usual burdens of a long-lived project, and certain areas had grown untouchable as developers turned over.

MacLean had onboarded dozens of undergraduates, graduate students and postdocs to the lab, so he already had a method for bringing a newcomer up to speed on this code. He noticed that an AI tool with no knowledge of Skyline was in the same position as a new developer, and he applied the same method to it. In his words: "I could introduce Claude through Claude Code to my large project as I would a trainee developer: by explaining enough to achieve a successful limited project and produce improved context for the next iteration."

The method he describes has two products in each round. One is a finished project of limited scope, and the other is better recorded context for the round that follows.